**I'm new here and don't want to bother anyone. Claude Code says `spend limit reached` through our company's Claude apps gateway. When should I stop waiting and actually ask someone?**

The person to ask is the gateway operator, who set the spend cap. Ask them to raise it in any of these three cases:

1. The message shows no reset time or date.
2. The reset has passed and your requests are still blocked.
3. You hit the cap routinely.

If none of those applies and the message names a reset, waiting is enough. Wait until the stated time, or until 00:00 UTC on the stated day when the message gives only a date such as `resets Dec 1`.